`claims.tid` matches the tenant ID in a Microsoft Entra token. In an Anthropic federation rule for Claude API Workload Identity Federation, it serves as defense in depth. The tenant-specific issuer URL already pins your tenant, but the extra match guards against configuration drift should someone edit the issuer record later. It sits next to the `oid` match that identifies the workload:

```json
"claims": {
  "oid": "<FULL_OBJECT_ID>",
  "tid": "<TENANT_ID>"
}
```